Tomás is a student teacher who has barely touched AI tools. He wants the educator training his mentor suggested, but he prefers to understand the basics thoroughly first and wonders whether one short course will be enough.

The Claude Academy course "AI Fluency for pK–12 educators" covers the foundational AI Fluency concepts only lightly, because its curriculum is focused on educators. Learners who want deeper understanding may complete two other courses before starting it: "AI Fluency: Framework & Foundations" and "AI Capabilities and Limitations." These are suggestions for people who want more depth. Given his preference, Tomás could take both first and then begin the educator course, which builds on "AI Fluency: Framework & Foundations" and applies the 4D Framework (Delegation, Description, Discernment and Diligence) to teaching tasks.